**Replacing a whole file in Claude Managed Agents**

To set everything in a file at once, an agent in the beta Claude Managed Agents API supplies two strings: the complete text in `content` and the target path in `file_path`. The operation overwrites the file in full. These two fields make up `BetaManagedAgentsAgentToolset20260401WriteInput`, the input payload for the tool called `write` in the `agent_toolset_20260401` toolset.

```
BetaManagedAgentsAgentToolset20260401WriteInput object
  content: string
  file_path: string
```